A chief operating officer at a media agency approves new suppliers, and the memos she receives depend on who wrote them. Purchasing rates one way, the security team another, and the lawyers use a layout of their own.

One of her managers has already built a custom skill in Claude Cowork called `/vendor-risk`, made by telling Claude the team's rules during a vendor review and saving that work as a skill. The skill carries the team's risk tiers, its deal-breaker controls and its memo format. Sharing it with teammates solves her problem: procurement, security and legal then score every vendor the same way, and the approval chain reads a consistent memo no matter who ran the review. She asks the manager to share `/vendor-risk` with all three groups.